Canva Code was the setting in which Claude Fable 5.1 built a rhythm game, according to a customer testimonial on Anthropic's Claude Platform page. The game used real music, and its gameplay was on-beat and matched to the level that the model had generated. The customer said this was "something no other model we tested delivered," a comparison limited to the models it tried.